A bakery chain's allergen-free menu rewriter pauses, and the support bot must route the case: finance if money ran out, the store manager if someone pressed stop. The pause event looks the same both times.

In Claude Managed Agents (beta), `workflow_run.status_idle` doesn't say why a dynamic workflow run (the agent's multi-thread job) is idle. The cause, the budget or the client's interrupt, has to be found on the session:

1. Check the session's `stop_reason`. The value `budget_reached` means that the budget paused the run.
2. While the session reports `requires_action` instead, because a call waits on the client, use one of two other checks. Look for a `session.thread_status_idle` with `stop_reason` `budget_reached` from one of the session's threads, or compare the session's `usage.list_cost` with its budget.

The bot runs the second step before ruling the budget out.